**Omitting `bucket_width` on `user_usage_report`**

`bucket_width`, the time-bucket parameter of `GET /v1/organizations/analytics/user_usage_report`, is optional. When a request to this legacy Claude API report for Claude Enterprise organizations leaves it out, rows are not divided by time: each one aggregates the full requested range. In that mode `starting_at` and `ending_at` are each rounded down to the hour. The request below therefore aggregates from 09:00 up to 17:00 UTC.

```
GET /v1/organizations/analytics/user_usage_report?starting_at=2026-03-02T09:30:00Z&ending_at=2026-03-02T17:45:00Z
```